tinyshop, the sample shop service in Anthropic's claude-cookbooks repository, has order rules in its `RULES.md` that protect order data. Each order owns its data, so changing one order never changes another. Merging line items never loses quantity. Every change of an order's status writes exactly one audit entry, and that entry names who made the change.